**Is there a simple rule for when an unlink has to come before a new approval in Linked billing?**

Yes. In Linked billing, part of the Claude Platform OAuth beta, the state of the connection decides it. The connection is the record that ties the customer's Claude organization to their user profile.

- **Ended (the profile reads Unlinked):** Nothing is left to unlink. Send the customer to approve with their existing profile.
- **Active, without a refresh token:** Leave it linked and send them to approve again. The exception is a leaked access token, which calls for an unlink first.
- **Active, with a refresh token:** Unlink first, then have the customer approve again. This applies even if you no longer hold that token.

A connection has a refresh token when the customer approved `offline_access`.